Priya is building an agent that tidies a company's shared code repositories. Her first draft wraps every action in a home-made if/else block that approves the harmless ones and stops to ask about the rest. The block grows every week.

The Claude Agent SDK already provides these controls. It manages how Claude uses tools through permission modes, hooks, and declarative allow/deny rules. Modes and rules define what is allowed automatically. The `canUseTool` callback, a function her app supplies, handles calls that still need approval.

In Python, her rules become options:

```python
allowed_tools=["Read", "Grep"]
disallowed_tools=["Bash(rm *)"]
```

`Read` and `Grep` are auto-approved, apart from reads from network paths, and Bash calls matching `rm *` as written are denied. The TypeScript names are `allowedTools` and `disallowedTools`. Her interactive approval logic moves into `canUseTool`.